**Q: I've got finals coming and the bar after that. What does the Claude for Legal student plugin offer for practicing my weak areas and guessing what an exam will focus on?**

A: Two commands in the law-student plugin of Anthropic's Claude for Legal repository address exam preparation. `/law-student:bar-prep-questions` gives you either MBE (Multistate Bar Examination) questions or essay questions, targeted at your weak subjects. `/law-student:exam-forecast` works from past exams, analyzing them to forecast what is likely to be emphasized. Its output is a forecast of likely emphases, which is different from knowing what the exam will contain.

```
/law-student:bar-prep-questions
/law-student:exam-forecast
```